**A flag that stops Claude Code at startup in both environments**

Once an administrator deploys a readable, parseable `managed-mcp.json`, the file that fixes which MCP servers Claude Code runs, users can't swap that set out from the command line. Servers passed with `--mcp-config` cause an exit on a workstation, while a cloud session skips them apart from a few exceptions. One flag ends startup in workstations and cloud sessions alike, because it asks to replace the managed set: `--strict-mcp-config`.